**What arguments does `/claude-api managed-agents-onboard` take?**

*Cheat sheet, anyone?*

The command sets up Claude Managed Agents, Anthropic's hosted agent product, and it has three forms:

```
/claude-api managed-agents-onboard
/claude-api managed-agents-onboard https://...
/claude-api managed-agents-onboard deep-researcher
```

The bare form runs the onboarding interview, which begins by asking you to describe the agent you want. Adding a URL skips that interview, because the page that the URL names replaces it. Adding a quickstart name such as `deep-researcher` onboards from that template.

During the interview, once you have described the job, a template that fits is offered once before the flow continues.